Amara, a junior developer at a Claude Enterprise organization, was asked to pull the release history of a Plugin that everyone calls "Code Review Helper". Her notes hold that name, an ID beginning `pluginver_` and an ID beginning `plugin_`, and she isn't sure which belongs in the URL.

List Plugin Versions, in Anthropic's Plugins API, takes one path parameter, `plugin_id`. It is a string holding the ID of the Plugin, prefixed `plugin_`. The display name is not that ID, and a `pluginver_` value identifies a single version. Amara's request therefore looks like this:

```bash
curl https://api.anthropic.com/v1/organizations/plugins/plugin_01JyHfbRkZvD1gW7oTqXc3Ne/versions \
    -H 'anthropic-version: 2026-10-21' \
    -H "Authorization: Bearer $ANTHROPIC_API_KEY"
```

She substitutes her own Plugin's ID for the sample value. The Plugins API is available to Claude Enterprise organizations only.